Context exhaustion is a risk for long-running agents on the Claude API: the context window fills before the task is complete. Two tool-related items consume it. The first is tool definitions, the schemas that describe the tools Claude can call. The second is `tool_result` blocks, which carry tool outputs and accumulate as the conversation continues. An agent with many tools carries more of the first kind, and an agent with many turns collects more of the second, so either trait can use up the available context.